Signing a git commit with a key held in an SSH agent or hardware-backed key manager fails inside the Code session sandbox of Claude Desktop on Claude for Government, because sandboxed commands cannot reach local agents through sockets. A macOS user can fix this while staying sandboxed by adding the agent's socket path under `sandbox.network.allowUnixSockets` in their Claude Code settings file. The tradeoff is that any sandboxed command in their Code sessions gains the ability to request signatures or authentication from that agent.